**Q: I just gave our workspace an EFS bucket, and now Claude Messages API calls fail with 503 `storage_not_ready`. Did I break the setup?**

Try again in a minute. Messages API requests can return the 503 error `storage_not_ready` after a workspace gets a bucket for Enterprise Frontier Safeguards (EFS), the Claude Platform program you're offering to your customers. A short wait followed by a retry is the fix for this error.

There is a separate step to do as well: verify the setup before any real traffic goes through the workspace. Retry after the minute, complete the verification, and then send your customers' requests.